**What the `ssh-` folders in `~/.claude/projects/` point to**

Conversation copies and unsent messages may persist on a developer's computer after the developer has deleted a session, and two places to search are the Claude Desktop data folder and the folders prefixed `ssh-` under `~/.claude/projects/`. Before that manual deletion, the session's title, branch name, and folder path stay visible in the list, untouched by Claude Desktop's removal of inactive local sessions. This is how SSH sessions behave in Claude Desktop's Code tab.